The unified HIPAA configuration on Claude Enterprise plans doesn't delete local work when an organization moves to it from the earlier HIPAA configuration for Claude Code (local mode) and Cowork (local mode). The move doesn't stop the existing cleanup either. Members' computers continue the cleanup they already run, which can permanently delete Cowork (local mode) tasks that have been inactive for 30 days, or for the cleanup period the administrator set.